**Can my Claude Code mod just auto-approve everything where `e.isReadOnly` is true? Seems harmless.**

Don't approve a call on that field alone. In a `tool.check` hook, the handler for Claude Code's decision on whether a tool call may run, `e.isReadOnly` is the tool's own report about the call. WebFetch and Agent calls both report as read-only, yet WebFetch requests a URL and Agent starts a subagent that runs tools of its own.

Two more details matter when you use it. The field is `true` when the tool reports the call as read-only and is otherwise absent, never `false`, so test for truthiness and don't compare with `false`. It also requires Claude Code v2.1.304 or later.